# Two kinds of client tool

A client tool in the Claude API is a tool whose calls are carried out by the developer's application. Claude returns a `tool_use` block describing the call, the application performs the work, and the outcome travels back in a `tool_result` block. Client tools come in two kinds, and execution does not separate them, because it stays with the application in both. The dividing line is authorship of the schema, the definition of the tool's inputs.

For a tool you define, such as an inventory lookup, you write the schema. For an Anthropic-schema client tool, Anthropic publishes the schema and trains Claude on it. Five tools belong to this second kind: memory, bash, text editor, computer use, and browser use.

Two of the five suit programming work. The bash tool issues shell commands inside a persistent session, so state is maintained between commands. The text editor tool views and modifies text files in order to debug, fix, and improve code.

Another two operate interactive environments. Computer use works at the level of a desktop, taking screenshots and driving the mouse and keyboard. Browser use works at the level of webpages, which it navigates, reads, and interacts with in a browser environment that belongs to you. With either one, a requested click or navigation happens only when your application performs it and reports back.

The remaining tool, memory, keeps information across conversations in files you control.

Claude Managed Agents is organized differently. It supplies a built-in toolset of its own, which Claude uses autonomously within a session, and it has its own method for adding custom tools. A developer moving to Managed Agents follows that method when bringing in a custom tool.